**`organization_compliance_restricted` on a Compliance API delete. Is there a workaround on my side?**

The guidance for this code is not to retry. If you need the content deleted, contact your Anthropic representative. The code arrives in `error.details.error_code` of a 403 `permission_error`, on a delete of a project in the new projects experience or of one of its files. It means that one of the organizations your key reaches has compliance settings that do not allow that kind of project to be deleted through the Compliance API. The project delete's message adds that the request cannot tell whether the project exists. This response can also come after an earlier call already deleted the project, so it does not show that the project is still there.